**Enterprise IP allowlist limitation: cloud scheduled tasks**

Blocking by the Claude Enterprise IP allowlist, a beta restriction to specific IP ranges, leaves a user's cloud scheduled tasks active. They keep starting runs on schedule or on GitHub events, with no time limit. The behavior applies to scheduled tasks in Cowork, scheduled tasks in the unified Claude experience, and Claude Code cloud scheduled tasks. From outside the list, the user can't open or change these tasks in the Claude apps.